# Porting notes: running a Claude Fable 5.2 service on Amazon Bedrock

A service written against the Claude API may rely on features that are tied to particular platforms. These notes cover three things to check when the same Claude Fable 5.2 service gains an Amazon Bedrock deployment.

**Endpoint and identifier.** Bedrock serves Claude Fable 5.2 and Claude Mythos 5.2 on the `bedrock-runtime` endpoint and no other. The model is named by an inference profile ID, such as `global.anthropic.claude-fable-5-2` or `global.anthropic.claude-mythos-5-2`.

```python
# Python
model = "claude-fable-5-2"                   # Claude API
model = "global.anthropic.claude-fable-5-2"  # Amazon Bedrock
```

**Retrying refusals.** A request that Claude Fable 5.2 refuses can be retried on another model by server-side fallback, by the SDK middleware, or by your own retry code. Server-side fallback is a beta feature on the Claude API and Claude Models on Google Cloud (Anthropic managed). Bedrock is not one of those two, so a design that depends on server-side fallback needs a different retry path there.

**Seeing dropped thinking blocks.** Thinking blocks from these models are valid only in the account that produced them or in a linked account. A block sent from another account is dropped and the request still succeeds. The report of such drops is platform specific: on the Claude API and Claude Models on Google Cloud (Google managed), sending the `thinking-binding-controls-2026-08-01` beta header makes the response list each one in `input_transformations` with `reason: "organization_binding_mismatch"`. Monitoring built on that entry covers those two platforms.

The two Google Cloud offerings differ here. Server-side fallback is on the Anthropic managed one, and the drop report is on the Google managed one.